A film post-production house runs an agent on its own server to check subtitle files, and that server sends its model calls to a Microsoft Foundry resource. The developer knows one of the studio's Azure subscriptions has Anthropic's no-retention arrangement. She's unsure whether an agent's traffic counts, or only ordinary calls.

The agent uses self-hosted Claude Managed Agents, and the arrangement is legacy zero data retention (Legacy ZDR). It covers the server's model calls in the same way as other Foundry calls, on one condition: Legacy ZDR must be enabled for the Azure subscription that holds the Foundry resource.

So she finds out which subscription that resource lives in. ZDR on a different subscription or on a Claude Console organization doesn't carry over. If the right subscription lacks it, eligible customers can request it through the Anthropic account team or the Microsoft seller, subject to Anthropic's approval.